**Q: Our Claude Messages API calls worked yesterday, and now they fail with `organization_mcp_servers_disabled`. What happened, and what else will break?**

That code means your organization's **Allow access to the MCP connector** setting is off. An organization admin controls it on the **Capabilities** page of the Claude Console. It governs the MCP connector, the beta feature that connects Claude to remote Model Context Protocol servers. While the setting is off, expect three effects:

- A Messages API request containing `mcp_servers` fails with `organization_mcp_servers_disabled`.
- In a message batch, every request containing `mcp_servers` comes back with an `errored` result.
- Claude Managed Agents sessions can't use MCP servers.

If an admin changes the setting, the change can take up to an hour to apply.